Five is the number of released legal holds that the claude-for-legal litigation-legal plugin displays in its portfolio-wide hold report. A release is the step that closes a hold, usually when a matter ends, and the report gives the five latest releases with dates. They appear at the very end of the `/legal-hold --status` output, under the heading "Recently released".